# Case study: turning shop messages into Rust structs

A small plant nursery receives orders as free-form sentences and wants typed values for its billing code. Its developer uses structured outputs in the Anthropic Rust SDK, which is in beta. Structured outputs make Claude reply with JSON in a shape that the program chooses, and in Rust that shape is a type.

The method for this is `parse()`, available once the `schemars` Cargo feature is on:

```bash
cargo add anthropic schemars serde --features anthropic/schemars,serde/derive
```

```rust
#[derive(serde::Deserialize, schemars::JsonSchema)]
struct Order {
    product: String,
    /// Unit price in dollars
    price: f64,
}

let question = MessageParam::user("Extract the order: one fern for $12.25");
let params = MessageCreateParams::builder()
    .model(Model::ClaudeOpus5_6)
    .max_tokens(1024)
    .messages([question])
    .build();
let reply = client.messages().parse::<Order>(params).await?;
let Order { product, price } = reply.parsed_output?;
println!("{product}: ${price}");
```

Naming `Order` in `parse::<Order>` gets JSON that matches the struct, already deserialized. Note the second `?`: the typed value lives in the reply's `parsed_output` field and has to be unwrapped there.

The same program sends thank-you notes with plain `create()`, and the developer handles failures on that path explicitly. A failed call returns `CallError`. Errors from the API arrive as `CallError::Api`, where `error.kind() == ApiErrorKind::RateLimit` identifies a rate limit. A response that doesn't fit its type arrives as `CallError::Decode`, and the developer logs the message ID from it by reading the response one field at a time with `unvalidated()`:

```rust
match client.messages().create(note_params).await {
    Ok(message) => println!("{}", message.text()),
    Err(CallError::Decode(error)) => {
        if let Some(message) = error.unvalidated::<Message>() {
            println!("{}", message.id()?);
        }
    }
    Err(error) => return Err(error.into()),
}
```